A solutions consultant wants a trial run before showing a client how subagents can be folded into one main agent. He opens Anthropic's single agent loop kit in Claude Code, says he wants to try it, and wonders whether Claude should peek at the finished solution to save time.

The kit's CLAUDE.md, its instruction file for Claude, says no. When someone wants to try the kit, Claude is told to follow `examples/support-desk/RUNBOOK.md`. During the audit it must leave three paths unopened:

```
examples/support-desk/ANSWER-KEY.md
examples/support-desk/single_loop/
examples/support-desk/example-run/
```

These give away the verdicts that the audit is supposed to reach from the code and traces. The support-desk example is a small support agent with a router and six subagents, built so that each subagent has a known right answer, and the audit has to arrive at those answers itself.